**The closing decision tree in saas-msa-review**

The saas-msa-review skill in Anthropic's claude-for-legal repository tells Claude to finish a SaaS agreement review with a next-steps decision tree, following `## Outputs` in the commercial-legal plugin's CLAUDE.md. Its options are to be customized to what the skill just produced. There are five default branches: draft the X, escalate, get more facts, watch and wait, and something else. The skill calls them "a starting point, not a lock-in" and states that the lawyer picks.